**Q: My company runs Claude on Microsoft Foundry and a sister team uses AWS. I thought betas like per-message effort only shipped on Anthropic's own API. Are we out of luck?**

No. Per-message effort, which changes the effort level mid-conversation through a system message, is in beta on all of these:

- Claude API
- Amazon Bedrock, including `bedrock-runtime`
- Claude Platform on AWS
- Claude Models on Google Cloud, both Anthropic managed and Google managed
- Microsoft Foundry

The supported models differ by platform, so check yours. Microsoft Foundry hosted on Azure supports Claude Opus 5.5, Claude Opus 5, Claude Sonnet 5.6, Claude Sonnet 5.5 and Claude Haiku 5.5. Amazon Bedrock supports Claude Fable 5.1, Claude Mythos 5.1 and Claude Opus 5.5, and `bedrock-runtime` has its own list.